Suppose a team requires that new API routes have an integration test, that database queries be scoped to the caller's tenant, or that log lines omit email addresses, user IDs and request bodies, and its pull request reviews never check for this. Writing those rules into `REVIEW.md` asks Claude Code's Code Review to flag them on each pull request. Be aware that certain instructions require the root file on a protected default branch.